**Q: One of my findings in the Claude Security plugin's fix record says `"confirmed": false`. Am I right that this means the exploit didn't hold up against the original code, and not that the fix was bad?**

That's right. In `patches.json`, the fix record of the Claude Security plugin for Claude Code, `confirmed: false` means the verifier named what in the pre-change code defeats the finding's exploit, so the unit was declined as not confirmed. An example is a reported SQL injection where the sort parameter only selects one of three constant column names and the query is parameterised. A value of `true` is accepted and carried to `patches.jsonl` but renders nothing. If a still-reachable attack path into other code is reported beside `confirmed` false, it is recorded with kind `set_aside`.